**Deciding whether Claude Desktop users need different bootstrap responses**

Per-user credentials, model allowlists, and telemetry attribution are the reasons to vary Claude Desktop configuration by user or group. When none applies, the organization's bootstrap server (its HTTPS endpoint for configuration) can hand all entitled callers one default profile. In this Node.js example, a `power` profile with more models and egress hosts sits beside that default:

```js
const BASE = {
  inferenceProvider: "gateway",
  inferenceGatewayBaseUrl: "https://YOUR_GATEWAY_HOST",
  inferenceGatewayAuthScheme: "bearer",
};
const PROFILES = {
  default: { ...BASE, inferenceModels: ["claude-sonnet-5"] },
  power: {
    ...BASE,
    inferenceModels: ["claude-opus-5", "claude-sonnet-5"],
    allowedEgressHosts: ["pypi.org", "registry.npmjs.org"],
  },
};
```